The developer of a math homework helper appends a friendly note, "Here's the result", each time the app returns its calculator's output to Claude. Soon the helper answers with nothing after calculations.

That note is a common cause of empty responses with `stop_reason: "end_turn"` in the Claude Messages API. A `tool_result` block carries a tool's output back to Claude. Text placed immediately after it sets a pattern of user input after every tool use, and Claude follows the pattern by ending its turn. The fix is to send the result alone, as these Python messages show:

```python
# Incorrect
{
    "role": "user",
    "content": [
        {"type": "tool_result", "tool_use_id": "toolu_123", "content": "6912"},
        {"type": "text", "text": "Here's the result"},
    ],
}

# Correct
{
    "role": "user",
    "content": [
        {"type": "tool_result", "tool_use_id": "toolu_123", "content": "6912"}
    ],
}
```

The rule is to never add a text block immediately after a `tool_result`.